# How to prepare a Claude Console OAuth app for connector sign-up

These steps get an OAuth app ready so that people can sign up for your product with their Claude account while they add your connector in Claude. Signing in with Claude is in beta.

Plan on a single OAuth app in the Claude Console that serves both your product and your connector. Every app assigns a person its own identifier, `sub`, so a second app can leave one person with two accounts.

1. **Open or create the app.** If your product already supports signing in with Claude, open that existing app. This applies even when you have a separate app for Linked billing. If your product has no such app, create one that is a confidential client.

2. **Add the redirect URI.** Go to the **Settings** tab and check whether a registered redirect URI already points to your authorization server. If none does, add one and click **Save changes**. Take care with a live app: adding a redirect URI can start a review, and the review can limit sign-in to test users.

3. **Set up client authentication.** For a confidential client, configure client authentication so that it accepts your authorization server too. The server needs a way to authenticate as the app, such as a client secret or client assertions from AWS, Google Cloud or Kubernetes.

4. **Set who can sign in.** On the same **Settings** tab, check **Who can link**. If it reads **Test users only**, add your test users. If it reads **Limited to your organization**, going ahead means opening the app to other people. That change can stop members who aren't test users from signing in until Anthropic approves the app.